**I'd been telling my team that review removal in an EFS bucket clears every prefix starting with `review-`. Can someone confirm?**

That overstates it. In the Amazon S3 Terraform setup file for a customer-held bucket with Enterprise Frontier Safeguards (EFS) on Claude Platform, the review role using source identity `anthropic-efs-review-removal` reaches three prefixes: `review-cases/*`, `review-summaries/*` and `review-notices/*`. It can list versions there (`s3:ListBucketVersions`) and permanently delete them (`s3:DeleteObjectVersion`). `review-responses/*` appears in neither `ReviewRemovalListsVersions` nor `ReviewRemovalDeletesVersions`.

The removal identity is also shut out of the role's everyday work. The object read, object write and `s3:ListBucket` statements each carry a `StringNotEquals` condition on `anthropic-efs-review-removal`, so a removal session cannot use them.